# How to show a "searching" status from a streamed Claude response in Python

A chat interface that streams Messages API responses with the web search tool receives search events in the same stream as text. The stream pauses while a search runs, so a status line tells the user what is happening. The handler below takes each event's parsed `data` object as a Python dictionary.

```python
queries = {}  # block index -> query JSON text

def handle(event, show):
    if event["type"] == "content_block_start":
        block = event["content_block"]
        if block["type"] == "server_tool_use" and block["name"] == "web_search":
            queries[event["index"]] = ""
            show("Searching", block["id"])
        elif block["type"] == "web_search_tool_result":
            show("Search finished", block["tool_use_id"])
    elif event["type"] == "content_block_delta":
        delta = event["delta"]
        if delta["type"] == "input_json_delta" and event["index"] in queries:
            queries[event["index"]] += delta["partial_json"]
```

1. **Start the status.** A `content_block_start` event with a `server_tool_use` block named `web_search` marks the beginning of a search call.
2. **Collect the query.** It streams through `content_block_delta` as an `input_json_delta`, with its text in `partial_json`.
3. **Hold through the pause.** Leave the status visible while the search runs.
4. **Clear the status.** A later `content_block_start` delivers the `web_search_tool_result` block. Its `tool_use_id` matches the `id` from step 1, so the handler knows which search ended. Claude's cited answer comes next.

Each search counts as one use, however many results the block lists. If the block's `content` is a `web_search_tool_result_error` object instead of a list, the search failed and is not billed.

Returned results also have a token cost. They count as input tokens if Claude searches again in the same turn, and they count as input tokens in the conversation's later turns.